A cautious general counsel hesitates to touch her settings. She fears that a request will be written to disk before she understands its effects, or that one tweak will drag her through every setup question again.

The `customize` skill of the Legal Builder Hub plugin, in Anthropic's claude-for-legal repository, lays down a fixed order for edits. It tells Claude to show the current value, ask for the new value, explain what changes downstream, confirm, and then write it to the config. Writing comes last, after she has seen the consequences and agreed.

One of the skill's guardrails addresses her second fear: "One change at a time. Don't re-ask the whole interview." When the edit is finished, the skill has Claude close by asking "Anything else?" and reminding her that `/legal-builder-hub:customize` can be run anytime.